**Why one conversation ends up on several models**

Cost, availability and newer models all push a Claude API conversation across model boundaries. A simple turn goes to a cheaper model. An unavailable primary model triggers a fallback. A chat begun on Claude Fable 5 is upgraded to Claude Fable 5.1. In each case, `thinking` blocks written by one model get replayed to another, and the API must ask whether the receiving model reads them. That question is the model check.